Community Funding NZ, All Too Human's plugin in the Claude marketplace, keeps a set of details on each New Zealand grant funder in its database. It records what the funder funds, where, who is eligible and typical amounts. It also holds the funder's own priorities and preferred language, common mistakes that get applications declined, and required documents. In many cases it has the actual application form questions as well. Funding rounds with opening and closing dates are included where All Too Human has them.